Tomás, an engineer at an online retailer, has been squeezing the environment and the owning team into Workspace names, producing strings like "prod-platform-search". He wants structured labels that he chooses himself.

The `tags` body parameter of the Claude API's Update Workspace endpoint (`POST /v1/organizations/workspaces/{workspace_id}`) fits. Tags are user-defined key-value pairs in which the values are strings, and the parameter also accepts null. One naming rule applies: a key may not begin with `anthropic`. A key such as `anthropic-env` is therefore out, while `env` is fine.

```json
{
  "tags": {
    "env": "prod",
    "team": "platform"
  }
}
```

With this body, Tomás records the environment and the team as separate tags and can keep the Workspace name short.